**Which servers work with MCP events in Claude Code**

MCP events, a public beta feature of Claude Code v2.1.345 or later, lets Claude subscribe to events only from certain Model Context Protocol (MCP) servers. The server must use HTTP or stdio, must be on MCP protocol revision 2026-07-28, and must be one that you add to Claude Code yourself, for example with `claude mcp add` or in `.mcp.json`. Support doesn't yet extend to claude.ai connectors.